**Knowing the AWS login is about to lapse**

An actuary uses Claude Desktop through her employer's Bedrock setup. More than once she has sent a long request only to get an error because her sign-in had run out, so she now sets a kitchen timer to remind herself to log in again.

Claude Desktop v1.19367.0 (2026-07-07) added a "session expires soon" warning for third-party (3P) deployments like hers. It covers two sign-in types: Bedrock SSO (single sign-on) and AWS-profile sign-in. The warning's purpose is to let users re-authenticate before they hit an error. With that update installed she can retire the timer. When "session expires soon" appears, she signs in again through her Bedrock SSO or AWS profile and then carries on with her request.